A developer migrating a shared or unattended Claude API workload away from a legacy workspace key needs a key that continues to work when one person leaves. The person to ask for that key is an organization admin, who creates it. The type in question is the service account key, made by choosing a service account in the **Linked account** setting in the Claude Console. Once the admin has created it, the key is deployed in place of the old workspace key, which acted as no one.